**Getting camera and audio running in a browser with the Zoom Video SDK**

Before a browser app can send video and audio, it needs a joined session and a media stream object. The order is: create a client, initialize it, join, get the stream, then start media.

```javascript
import ZoomVideo from '@zoom/videosdk';

const client = ZoomVideo.createClient();
await client.init('en-US', 'CDN');
await client.join(topic, signature, userName, password);

const stream = client.getMediaStream();
await stream.startVideo();
await stream.startAudio();
```

`startVideo()` and `startAudio()` are called on the object returned by `client.getMediaStream()`. This sequence is the Zoom Video SDK web quick start given in the custom video guide of the partner-built Zoom plugin for Claude.